**Questions and answers on the Zillow plugin for Claude**

*What can the plugin say about one specific home?*
Its Claude marketplace listing says that it returns detailed property information for an address. It also gives access to Zestimates, Zillow's home value estimates. Among its tools, `zillow_property_details_by_address_or_name` is the one named for property details.

*Does it cover more than individual properties?*
Yes. The listing describes real estate insights at the level of a city or neighborhood, along with information for understanding local market trends. One tool, `zillow_city_neighborhood_real_estate_information`, is named for city and neighborhood information.

*How many tools are named for Zestimates?*
Four are: `get_rent_zestimate`, `get_zestimate`, `get_zestimate_history` and `get_zestimate_info`.

*How many tools does the plugin have in all?*
It has nine. Besides the four Zestimate tools, the property details tool and the city and neighborhood tool, the list includes `zillow_property_search`, `calculateHomeAffordability` and `interestRateMortgagePaymentSimulator`.

*Where do the mortgage rates come from?*
Zillow Home Loans supplies them. The listing says that live rates from that source are used when the plugin works out how much home a person can afford and what the monthly mortgage payment would be.

*Which country does the search cover?*
The listing refers to the United States, describing a search across millions of U.S. homes and rentals.